**I want Claude Opus 5.6 to always call my `lookup_order` tool on the first turn. How do I require that?**

You can't require it through the API, because Claude Opus 5.6 doesn't allow a forced tool call. The `tool_choice` types it takes are `auto`, the default, and `none`; any other type can return a 400 error. To get the call, ask for it in the prompt, for example by telling the model to use `lookup_order` before it answers.

If you remember forcing tools before, that code needs an edit. This is one of the changes for Messages API migrations from Claude Opus 5, Claude Opus 4.8, Claude Opus 4.7 and Claude Sonnet 5.